**Q: I don't want to ask every developer to export six shell variables. Can I roll out Claude Code's OpenTelemetry config centrally?**

Administrators can configure it for all users in Claude Code's managed settings file. Put the variables in the `env` block:

```json
{
  "env": {
    "CLAUDE_CODE_ENABLE_TELEMETRY": "1",
    "OTEL_METRICS_EXPORTER": "otlp",
    "OTEL_LOGS_EXPORTER": "otlp",
    "OTEL_EXPORTER_OTLP_PROTOCOL": "grpc",
    "OTEL_EXPORTER_OTLP_ENDPOINT": "https://collector.example.com:4317",
    "OTEL_EXPORTER_OTLP_HEADERS": "Authorization=Bearer example-token"
  }
}
```

This example enables telemetry and sends both metrics and logs to one collector over gRPC, with a bearer token for authentication. If **OTLP endpoint** is set under **Telemetry & updates** in the Enterprise Admin Console, terminal sessions that export there keep using the console's collector, whatever endpoint you put in this file.